`inference.credentials` with `supplier: env` makes a self-hosted Claude Managed Agents server read a model gateway's one long-lived key from an environment variable. The settings file names the variable and never contains the key's value.

```yaml
inference:
  credentials:
    supplier: env
    env: { var: LLM_GATEWAY_KEY }
    send_as: { header: x-api-key }
```

Here, `send_as` names the header that carries the key. Leave it out and the server sends `Authorization: Bearer <key>`.